# Troubleshooting: reading a remote machine's SSH logs when Claude Desktop connects to it

Claude Desktop's SSH sessions run Claude Code on a remote machine, and they leave traces in that machine's SSH server log. The entries below cover what administrators see there.

## You need to know who connected

Read the SSH server's log on the remote machine. A login from Claude Desktop looks like a login from a terminal, so expect ordinary login entries.

## The log shows repeated failed logins for one user

Check whether the machine now refuses that user's key while one of their tasks still runs there. In that situation Claude Desktop keeps trying to log in, and the server records each try as a failed login.

## Connections close before any login

These can be Claude Desktop testing the SSH port. For the test, Desktop opens a connection to the port, sends nothing, and closes it.

## The SFTP log lists fewer files than the session touched

The SFTP log covers only files that pass through the SSH server's SFTP service, and a session has other routes to files. Claude Code reads and edits files directly on the machine, and some files that Claude Desktop reads, saves, and transfers don't go through the SFTP service either.

For a record of which files a session reads or writes, audit file access on the remote machine itself. On Linux, `auditd` is one tool for that.